The PDF lives at a web address, and a batch request to Claude should contain it as a base64 source. In that case the source's `data` field needs a base64 string of the file. A Python program preparing a Message Batches API call gets it by fetching the file with redirects followed, encoding the content and decoding the result as UTF-8, with `pdf_url` holding the address:

```python
import base64
import httpx2

source = {
    "type": "base64",
    "media_type": "application/pdf",
    "data": base64.standard_b64encode(
        httpx2.get(pdf_url, follow_redirects=True).content
    ).decode("utf-8"),
}
```

The two functions doing the work are `httpx2.get` and `base64.standard_b64encode`.